Format conversion, key lookup and arithmetic are three kinds of step that an agent built on the Claude API can hand to application code. None of them requires a model call when the application is able to do the work itself. Removing such steps matters for latency because each call pays its own time to first token (TTFT), and in a multi-turn agent the number of calls is often the largest part of the wait.